**Is there a good prompt for getting Claude to map out a procedure I do over and over?**

Claude Academy's AI Fluency for Scientists (beta) course offers one. Replace the bracketed placeholder with a description of your own workflow:

```
Here is a workflow I repeat: [your workflow]

Ask me up to five questions about how I do it. Then break it down into steps. Be extremely specific and granular in your steps. Answer in a table: the step, its inputs, its process, its outputs, and how I would check that the step went right.
```

The prompt has Claude ask questions before it writes anything up, so answer those first. The table it requests has five columns, and the last one gives you a way to check each step.